Invoking a build tool, calling a package manager, issuing git commands, using a system utility or launching a script are all within Claude Code's reach, because it can run the same commands that its user could type. That reach comes from access to the user's terminal, which Claude Code receives once it has been started in a directory with the `claude` command.